A teammate signs in to the Claude Console looking for an agent that was just created on the team's own Claude Managed Agents server and finds nothing. The absence is expected and doesn't indicate that creation failed. Resources on a self-hosted Claude Managed Agents server aren't listed in the Claude Console at all. To see the agent, the teammate should open the console that runs on the self-hosted server.